Claude Opus comes in four versions on the `bedrock-mantle` endpoint, where Claude in Amazon Bedrock serves the Messages API:

| Model | Model ID | Access |
| --- | --- | --- |
| Claude Opus 5.5 | `anthropic.claude-opus-5-5` | Check the AWS console |
| Claude Opus 5 | `anthropic.claude-opus-5` | Check the AWS console |
| Claude Opus 4.8 | `anthropic.claude-opus-4-8` | Open |
| Claude Opus 4.7 | `anthropic.claude-opus-4-7` | Open |

Open means available to all Amazon Bedrock customers. The criteria for Claude Opus 5.5 and Claude Opus 5 appear under Amazon Bedrock model access in the AWS console.